**Administration features on Claude Models on Google Cloud (Anthropic managed)**

The Admin API and the Claude Console both give access to workspaces on Claude Models on Google Cloud (Anthropic managed), the Claude API that Anthropic runs and that you reach through a Google Cloud project. Five more administration features are available there. User profiles handle end-customer attribution. The Usage and Cost Analytics API is offered in beta. The legacy Usage and Cost API is limited to its usage endpoint. The Rate Limits API reads limits. Spend limits for the organization and for workspaces are found in the Claude Console.